`accumulate()` is a method on a streaming request in the Claude API Rust SDK. It makes the stream build the final message in addition to delivering its events. Position matters: the call goes on the request returned by `create_stream(params)`, before `.await`. The assembled message is then retrieved from the stream with `final_message()`.

```rust
let mut stream = client.messages().create_stream(params).accumulate().await?;
let message = stream.final_message().await?;
```